**The confirmation envelope of a Compliance API delete**

The confirmation envelope is the small JSON object returned by each successful delete in the Claude Enterprise Compliance API. It has an `id` and a `type` discriminator. Delete chat produces this one:

```json
{
  "id": "claude_chat_01H5CWunD7RpVJ5bHa8RCkja",
  "type": "claude_chat_deleted"
}
```

Check `type` before treating the delete as confirmed. For Delete file, Delete project document, and Delete project, the exact value is given in each endpoint's response schema in the API reference.